To show which pull requests wait on which without a dependency diagram, a status page can put the order in the PR numbers themselves. PRs numbered `1.0`, `1.1` and `1.2` can land side by side, whereas `2.0` has to wait until every stage 1 PR is merged. The first digit marks a stage blocked on the one before it; the second separates parallel PRs inside a stage. This is the X.Y convention of the project-artifact skill in anthropics/claude-plugins-official, whose instruction to Claude is "don't draw a DAG".